**How to regenerate a test case from an edited plan**

These steps apply to the Claude Cookbook's Python notebook "Generate synthetic test data for your prompt template", which runs on the Claude API with the Anthropic Python SDK and `claude-sonnet-5-5`. They assume that one test case already exists and that Claude's plan for it, the text describing how to invent values for the template's variables, is stored in `planning_text`.

1. Print the plan and find the wording you want to change.

```python
print(planning_text)
```

2. Edit it with a string replacement. The notebook's example asks for numbered FAQ entries in the policy documents of a customer support bot:

```python
planning_text = planning_text.replace(
    "each with a question and answer format",
    "each with a question and answer format and associated number.",
)
```

The plan generated in your run may be worded slightly differently, in which case the replace call has to be rewritten around a phrase that your plan contains. Other realistic edits include asking for longer, more detailed documents, or for a more or less formal customer question.

3. Empty the list of examples, keep the plan, and call the notebook's generation helper:

```python
USER_EXAMPLES = []
result = get_test_data(prompt_template, USER_EXAMPLES, planning_text)
```

The order of arguments is the prompt template, then the examples, then the planning text. Only the examples are reset here; `planning_text` still holds your edit.

Because a plan is supplied, `get_test_data` adds it to the end of the prompt along with an instruction to follow it, so Claude is told not to draft a fresh plan. The new test case arrives as text in `result`, ready to be parsed into variable values.